After a short break, Raj picks up an earlier Claude Code conversation and immediately sends a message. One of his MCP servers, which supplies deployment tools, hasn't finished connecting. In his setup, tool definitions load into the prefix, the start of the request that prompt caching matches exactly, so he worries that the tool list will shift when the server arrives.

Claude Code handles this on resume. If the transcript recorded that server's tool definitions, the first request includes them as recorded, even though the server is still connecting. When the server finishes connecting with the same tools, the tool list doesn't change.

Two conditions apply: the transcript must have recorded the definitions, and the server must come back with the same tools. When both hold, Raj has no cache-related reason to wait for that connection before typing.